**`token_endpoint` and its neighbors in authorization server metadata**

`token_endpoint` must be an `https` address with no query when an authorization server accepts workload authorization grants from a self-hosted Claude Managed Agents deployment. On a private address, it has to share the host of the server's issuer URL. It appears in RFC 8414 or OpenID Connect metadata, served with no redirect, next to the exact `issuer` and a `grant_types_supported` value that includes the JWT bearer grant type.